The team lead at an aquarium wants a runbook before anyone touches the link between Claude and the tank-monitoring server. The network's gateway decrypts traffic, so vendor containers must be rebuilt to trust it, and nobody has written down the order of work or who owns the result.

For an MCP tunnel in Claude Enterprise, adding a forward proxy's certificate authority (CA) to the images takes five steps, in this order:

1. Verify the published images, and keep their digests.
2. Save the forward proxy's CA certificate.
3. Write the Dockerfile.
4. Build and push the images.
5. Pin your digests.

Verification comes first because the build commands use the verified digests. Only the images that the inspection choice needs, `tunnel-gateway`, `tunnel-client` or both, get built. The runbook also needs a named owner, because the aquarium is responsible for keeping the images that it builds current.